**Reviewing network usage with a Claude Code slash command**

Large payloads sent without compression, a lack of connection reuse, static assets with no CDN usage, no response caching strategy, and excessive API calls where request batching is missing are five network faults that Claude can be told to look for in a code review. Anthropic's November 25, 2025 guide to CLAUDE.md files collects them under a heading called "Network & I/O". That heading belongs to the guide's example Claude Code custom command, stored in a file called `performance-optimization.md`.